The developer of an onboarding tracker at a software company wants a table with one row per teammate, showing whatever instructions each has saved for Claude. His table comes back with far fewer rows than the organization has members.

That is the default behavior of the Compliance API endpoint `GET /v1/compliance/organizations/{org_uuid}/user_preferences` (beta, Claude Enterprise organizations only). Without options, it lists just the members who set at least one of `conversation_preferences` or `cowork_global_instructions` and whose instructions are not withheld. Withheld means the endpoint hides the values for certain members, such as those who started fresh in a domain claim.

Passing `include_unset=true` returns every current member, with `null` wherever a value is unset or withheld. When he only needs a small team, he can add up to 10 user IDs in `user_ids[]`. That filter narrows either the default list or the full one.